# How to keep one local MCP server running when the Enterprise Admin Console blocks the rest

The **Allow local MCP servers** switch on the Enterprise Admin Console's **Connectors** page controls local (stdio) MCP servers in Claude Code 2.1.335 or later. When it is off, Claude Code doesn't start the local servers that developers, projects, and plugins add. An administrator can exempt one server through the JSON on the console's **Claude Code** page.

1. Open the **Connectors** page and look at **Allowed plugin MCP servers**. If that field has entries, Claude Code ignores the list in your JSON and the local server won't start.
2. Check whether developers rely on Claude Code mods that add tools. A developer's mod can't add tools while the JSON contains `allowedMcpServers`.
3. Enter the server's exact command and arguments as a `serverCommand` entry:

```json
{
  "allowManagedMcpServersOnly": true,
  "allowedMcpServers": [
    { "serverCommand": ["node", "/opt/example/mcp-server.js"] },
    { "serverUrl": "*" }
  ]
}
```

4. Decide how remote servers are treated. The `*` entry lets through every remote server you haven't blocked. To narrow that, swap it for one `serverUrl` entry per permitted URL; remote servers added by developers, projects, and plugins then connect only when they are listed. Leave `*` out if the computers' managed settings carry their own `allowedMcpServers` list, because your list replaces theirs; copy their entries instead.
5. Ask a developer who has the server to start a new session and run `/mcp`. The server shows up there.

Switching **Allow local MCP servers** on again later does not cancel this JSON. It keeps applying, and any local server missing from the list remains stopped.